An insurance back-office team has an agent that fills in forms on a desktop through the Claude API. They logged real sessions and want to replay them on Claude Fable 5.2 to learn whether their code breaks Claude's earlier reasoning. Every replay returns a 400.

Their logged requests carry a `computer_20251124` tool, which Claude Fable 5.2 rejects with a 400 everywhere except Amazon Bedrock. An advisor other than `claude-fable-5-2` or `claude-mythos-5-2` gets a 400 on that model as well.

Some older request shapes, such as a non-default `temperature`, are converted before a replay. These two can't be converted in a captured request. The team should measure this traffic on the model it currently uses, provided that model runs the preserved-thinking check, which verifies each replayed `thinking` block against the `system` prompt, `tools` and messages before it.